Model choice, prompt caching, and the Message Batches API each reduce how many Claude API credits an application uses, and each suits a different situation. Choosing a model means picking one that fits each task. Prompt caching is meant for context that repeats across requests. The Message Batches API handles work that doesn't need an immediate response and costs 50 percent less. All three help the monthly credits included with Claude Max, Ultra, and Team plans last longer.